An engineer on a podcast-editing tool is filling in a team wiki table. It has one row per Claude feature in use and a column for how request data is kept. The newest row covers requests in which Claude calls a remote transcript-search server, and she is tempted to copy the entry from the row above.

That row should get its own answer. The requests use the MCP connector, the beta Claude Platform feature that connects the Messages API to remote Model Context Protocol (MCP) servers through `mcp_servers` and a matching `mcp_toolset`. The MCP connector is not eligible for zero data retention (ZDR). Its data is retained according to the standard policy. The correct wiki entry therefore reads: "MCP connector: not ZDR-eligible, standard retention policy."